**`enable_zoom` and the default that reversed**

`enable_zoom` is the field that turns zooming on for the earlier, beta computer use tool in the Claude API, and it defaults to `false`. The newer `computer_toolset_20260801` rejects that field and reverses the default: its `zoom` member, which lets Claude inspect a screen region at full resolution, is enabled unless you disable it. A toolset entry with no `configs` object therefore lets Claude zoom. The application then has two valid options, which are to implement the `zoom` action or to switch it off:

```json
{"type": "computer_toolset_20260801", "configs": {"zoom": {"enabled": false}}}
```